# Why a project usage chart can mislead

Suppose an analyst at a Claude Enterprise organization charts project activity from Compliance API data and sums `chats_count` across all projects under the label "chats". Three properties of the API affect that chart.

**The projects are not all the same kind of thing.** A classic project gathers chats. In the new projects experience, the project is itself one ongoing conversation, where Claude coordinates related work and begins a thread for each task. Such a project contains remote sessions and not chats.

**The count changes meaning.** For a project in the new projects experience, `chats_count` tallies remote sessions, with a ceiling of 5,000. A sum over every project therefore adds chats to sessions, and a value of 5,000 may be the ceiling and not the true total. Plot the two kinds as separate series.

**Deleted projects leave different traces.** After a user deletes a classic project, it is still listed and has `deleted_at` populated, so the chart must decide whether to filter it out. After a user deletes a project in the new projects experience, the API no longer returns the project or its files, and its sessions are deleted too. Its bar vanishes from the next refresh.

To split the series, the analyst might notice that some IDs begin with `chan_` (new projects experience) and others with `claude_proj_` (classic). Grouping by prefix is the wrong method, since project IDs are opaque strings. Group by `is_coordinated` instead. For drill-down, pass either ID form unchanged to the chat, file, and project endpoints that read a project by ID; they accept both.